**`BetaContentBlock` and `BetaContentBlockParam`**

`BetaContentBlock` is a union type in the Claude API beta Messages reference that includes `BetaTextBlock`, `BetaThinkingBlock` and `BetaRedactedThinkingBlock`, plus 15 more types. `BetaContentBlockParam` is a separate and larger union. It includes `BetaTextBlockParam`, `BetaImageBlockParam` and `BetaRequestDocumentBlock`, plus 21 more types. The two definitions read as follows:

```
BetaContentBlock = BetaTextBlock or BetaThinkingBlock or BetaRedactedThinkingBlock or 15 more
BetaContentBlockParam = BetaTextBlockParam or BetaImageBlockParam or BetaRequestDocumentBlock or 21 more
```